**Glossary for reading a Claude Platform OpenTelemetry setup**

**API span.** A span that the Claude API emits for a model request or a tool use that it runs, and sends to your destinations.

**Destination.** The record that gives the Claude API your observability platform's OTLP endpoint and the way to authenticate with it. After delivery, the service that you chose holds the spans outside Anthropic, and its retention and access controls apply.

**SDK span.** A span created by Claude SDK tracing in your client. It goes directly from your environment to your exporter. As with delivered API spans, the service that you picked then holds the data under its own retention and access controls.

**Zero data retention (ZDR).** API tracing is eligible for it, with restrictions for Covered Models. Each span has the same eligibility as the feature that produced it.

**HIPAA status.** API tracing is not eligible. An organization under HIPAA can still export metadata.

**Full content.** A content setting on a destination. If spans show no prompts or responses despite this setting, a possible explanation is that your organization has a HIPAA or FERPA data-handling restriction with Anthropic.

**Failing.** The value in the Claude Console's **Delivery** column after a destination's last delivery failed. Hovering over it displays the last error, which is the starting point for finding the likely cause.

**Disabled.** The **Delivery** value for a destination that receives no spans. Its hover text explains why.